Turning a Make scenario on or off from Claude maps to `scenarios_activate` and `scenarios_deactivate`, and running one maps to `scenarios_run`. Creating, changing and removing scenarios go through `scenarios_create`, `scenarios_update` and `scenarios_delete`, while `scenarios_list` and `scenarios_get` read them. Two more, `scenarios_interface` and `scenarios_set_interface`, concern a scenario's interface. Together these ten are the scenario tools of the Make plugin listed in the Claude marketplace.